On a developer's laptop, a Python SDK script for a genealogy story-writer seems to ignore the federation settings she just added. Her shell profile still exports an API key from a project she finished last year.

In a Linked billing setup (beta), SDK and CLI code takes the operator service account's federation settings from environment variables, and `ANTHROPIC_IDENTITY_TOKEN_FILE` names the file that holds the federation JWT. The operator service account is the developer's own account that sends requests billed to customers. Both `ANTHROPIC_API_KEY` and `ANTHROPIC_AUTH_TOKEN` take priority over federation, so either one left in the environment wins. She clears both before running SDK or CLI code:

```bash
unset ANTHROPIC_API_KEY
unset ANTHROPIC_AUTH_TOKEN
```

The Python client is then built with no arguments:

```python
client = anthropic.Anthropic()
```